# How the Activity Feed names Claude Tag setting changes

The Claude Tag API is in beta (header `experimental-claude-tag-2026-10-21`) and is available only to Claude Enterprise organizations. While an organization has the Compliance API on, changes to Claude Tag are recorded in the Activity Feed. In event names, an "agent" is a Slack channel or Slack workspace, so `ccr_agent_updated` is the event for a setting that changed on one of them.

The event's `updated_fields` says which settings changed, but it uses the feed's vocabulary instead of the setting names. Changing `enabled` produces `slackbot_version`, and editing `instructions` produces `system_prompt_addendum`. The settings `model` and `environment_id` gain a prefix and become `default_model` and `default_environment_id`. Only `guest_policy` keeps its name. One setting maps to two names: any change to `reply_mode` lists `self_sleep` and `wake_level` together.

## A name with no setting behind it

`is_virtual` sometimes sits next to the changed settings. It is not a setting. It reports that, until your API request, nobody had stored a setting or attached a Claude Tag Bundle in that place. There are two situations in which it appears:

* The channel was set up without any settings, for example by Claude's first use, by a person adding Claude, or through the API.
* Claude was never used in the workspace. A workspace that was set up by connecting its Enterprise Grid is the exception.

"Stored setting" has a narrow meaning here. A code channel, which is a channel started from another channel, has a starting model, and that model isn't counted. A reply mode that a person picked in Slack isn't counted either, even if reading the channel's settings returns it. A channel can therefore show a reply mode on a read and still have `is_virtual` in its `ccr_agent_updated` event.